**Telling a cloud review what you're working on**

If you'd like Claude to relate a review's findings to the task at hand, such as authentication work, you can say so when starting the review in Claude Code. Your words become a note that the launch dialog displays and that Claude refers back to when results come in. What gets reviewed is still the whole current branch, identical to a run with nothing after the command. This is the plain-words request form of ultrareview, a research preview feature:

```text
/code-review ultra check my auth changes
```